Reading his meal-planning agent's activity, Dev sees the location of a user's saved notes and assumes it is one big text file. He writes a system prompt telling the agent to print that path, and wonders where a second set of notes would go.

With memory stores in Claude Managed Agents (public beta; the API may change before general availability), the mount path is a directory that holds files. A memory store is a persistent container of text files, and Claude reads and writes inside its directory with standard file tools.

The Claude Cookbook shopping example of April 24, 2026, whose default model is `claude-sonnet-4-6`, showed this. The store was mounted at `/mnt/memory/shopper-preferences`, the agent saved its notes to `/mnt/memory/shopper-preferences/preferences.md`, and in a later session it listed the directory:

```bash
ls /mnt/memory/shopper-preferences/
```

Dev's prompt should refer to files inside the mount, since the mount itself is a folder.